A front-end developer, Ingrid, is tracing what a customer's browser does when connecting her company's app to Zoom. She sees two redirects in the network log and wants to know what each should contain.

They are the opening steps of Zoom User Authorization OAuth, as diagrammed in the Zoom plugin's OAuth flows guide (a Claude plugin in anthropics/knowledge-work-plugins). The user clicks "Add App", and the app redirects the browser to Zoom's authorization URL with four parameters:

```
https://zoom.us/oauth/authorize?
  client_id={ID}
  redirect_uri={URI}
  response_type=code
  state={RANDOM}
```

Here `state` is a random value chosen by the app. The user then sees Zoom's "Allow" page. After the user clicks "Allow", Zoom redirects back to the app's callback:

```
{REDIRECT_URI}?code={CODE}&state={STATE}
```

The second redirect carries the `code` that Ingrid's server will exchange for tokens.